**Design note: giving an internal agent access to Claude Platform documentation**

*Goal.* Our agent answers engineers' questions about the Claude API and should read the current pages on platform.claude.com to do so.

*Preferred path.* The recommended channel is the Claude Platform docs MCP server, a server that exposes the documentation to an agent session as tools. It offers four of them: `search_docs`, `get_doc`, `get_navigation` and `get_api_endpoint`. When `search_docs` and `get_doc` are available in the session, the agent uses them.

*Identifying the right tools.* Sessions often connect several MCP servers, and another one may also name a tool `search_docs`. The tool name therefore settles nothing. What counts is the name of the server, which must contain `claude-platform`. Our selection rule, in Python:

```python
DOCS_TOOLS = {"search_docs", "get_doc", "get_navigation", "get_api_endpoint"}

def is_claude_docs_tool(server_name: str, tool_name: str) -> bool:
    return "claude-platform" in server_name and tool_name in DOCS_TOOLS
```

Engineers who test in Claude Code will see the server name inside the full tool name, after the prefix `mcp__`, as in `mcp__claude-platform-docs__search_docs`.

*Fallback path.* Two conditions send the agent to plain fetching: the server's tools are absent from the session, or a call to one of them fails. In either case it reads the page with a web fetch tool or `curl`. Documentation URLs on platform.claude.com that end in `.md` return Markdown, so the response can be read as text. The agent attempts the fetch and does not assume in advance that it is blocked.

*Rejected alternative.* We considered using whichever `search_docs` tool the session lists first. That rule could pick a different server's tool, which is not the Claude Platform docs MCP server's.